**Server calls itself after a restart**

*Self-hosted Claude Managed Agents, Docker Compose dev stack. I re-ran `docker compose up` from the shell where I use `ant`, and now every turn fails. Why?*

That shell has `ANTHROPIC_BASE_URL` and `ANTHROPIC_API_KEY` exported so that the `ant` CLI reaches your server at `http://127.0.0.1:8400`. When `docker compose up` runs there, Compose hands both variables to the server. The server then sends its model calls to itself instead of to the Claude API.

Go back to a terminal where those variables aren't set and run this:

```bash
docker compose up -d
```

From then on, use two terminals: one only for `docker compose` commands, and one only for `ant`, with the two exports in it.